**A download's `path` and a tab's title come from the website too**

Short metadata values are easy to overlook, yet the website is behind them. The title and URL of a tab, plus the `url`, `path`, and `error` of a download, all count as page-supplied and untrusted when your code reports them in a `browser_state` block. Invisible text in the markup is a second route to Claude, closed by extracting the accessibility tree or visible text and leaving raw DOM source out. Both precautions apply when implementing Claude's browser use tool, `browser_toolset_20260801`.